**Which identifiers should my database store for a file I attach to a Claude Managed Agents session? I want to detach it later from a different Java process.**

Store two, along with the session ID. The upload gives you `file.id()`, the value used to attach the file. The call to `resources().add(...)` then returns a resource with its own `resource.id()`, which looks like `"sesrsc_01ABC..."`, and that second ID is the one that detaches it:

```java
var resource = client.beta().sessions().resources().add(session.id(), ResourceAddParams.builder()
    .betaManagedAgentsFileResourceParams(BetaManagedAgentsFileResourceParams.builder()
        .fileId(file.id())
        .build())
    .build());

client.beta().sessions().resources().delete(resource.id(), ResourceDeleteParams.builder()
    .sessionId(session.id())
    .build());
```

With the Anthropic Java SDK's beta session calls, attach by file ID and delete by resource ID.